**Q: I assumed there'd be an endpoint where I submit a company name and learn whether it qualifies for Enterprise Frontier Safeguards on Bedrock. Am I missing it?**

The check for Enterprise Frontier Safeguards (EFS) works through a list that you search yourself. On Amazon Bedrock, a platform (a company serving Claude to its own end customers) follows the same process as on Claude Platform. First, get the ID of Anthropic's newest eligibility list with this beta call in the Python SDK:

```python
import anthropic

client = anthropic.Anthropic()

page = client.beta.user_profiles.eligibility_lists.list(
    policy="efs_edc_20261119",
    limit=1,
)

for version in page.data:
    print(version.id)
```

The ID starts with `elst_`. Next, download that list to your own systems and look for the end customer in it. Hold on to the ID, because creating the user profile requires it.